An AI disclosure, as required by the AI Contribution Policy of the Model Context Protocol (MCP) project, has two parts. It states that AI assistance was used on the contribution, and it states the extent of that assistance. A contributor should make clear, for example, whether the AI helped with documentation comments or generated code. Saying only that AI was involved leaves out the second part. Trivial changes such as spacing or typo fixes need no disclosure at all.